**Five mistaken beliefs about Claude Tag settings in Slack**

Each belief below concerns the Claude Tag API, a beta for Claude Enterprise organizations that controls whether Claude is on in Slack and how it behaves.

*"Read-only mode will lock out our automation."* Read-only mode doesn't block API requests. An organization owner turns it on to keep people from turning Claude on by hand and to stop most manual changes between runs of a sync from version control.

*"Setting up a channel a second time wipes its configuration."* A channel that is already set up keeps its other settings when setup runs again with `enabled` set to `true`.

*"Off by default covers every unapproved conversation and nothing else."* The procedure reaches channels that are in use and group direct messages, and it might reach an approved channel shared across an Enterprise Grid. It leaves one-to-one direct messages uncovered. "Limit Claude Tag to specific channels" in the Claude Tag documentation explains how to limit those messages or a Grid's shared channels.

*"Clearing a setting can only make Claude quieter."* Clearing means sending `null`, so the inherited value applies again. When a sync clears a stored `false`, Claude can turn on. When it clears a guest policy of `restrict`, Claude can answer while a Slack guest is in the channel. Look for both before syncing.

*"A guest policy change matters only to future conversations."* The guest policy sets what Claude does while a Slack guest is present, and changing it can end Claude's running sessions. Check for such a change before a sync runs.